A newsroom stores its reusable headline-writing templates as prompts on a Model Context Protocol (MCP) server. A Python developer fetches them and then copies roles and text into Claude's message list by hand.

The Anthropic SDK's client-side MCP helper `mcp_message(message)` removes that step by converting an MCP prompt message to Claude API message format. Given an `AsyncAnthropic` client and a connected `mcp_client`, she applies it to each message and calls the beta messages API:

```python
from anthropic.lib.tools.mcp import mcp_message

prompt = await mcp_client.get_prompt(name="my-prompt")
response = await client.beta.messages.create(
    model="claude-opus-5-6",
    max_tokens=1024,
    messages=[mcp_message(message) for message in prompt.messages],
)
```

Colleagues working in other languages use these equivalents:

- TypeScript: `mcpMessages(messages)`
- C#: `BetaMcp.Messages(messages)`
- Go: `mcp.ToMessage(message)`
- Java: `BetaMcp.mcpMessages(messages)`
- PHP: `BetaMcp::message($message)`
- Ruby: `Anthropic::Mcp.message(message)`